`clinical-trial-forecast/prompts/condense_part.md` is a prompt template in Anthropic's GitHub repository anthropics/life-sciences. It belongs to the Clinical Trial Forecast skill, which estimates the probability that a registered clinical trial meets its goal. The template has Claude condense one part of a report on a given indication and asset to a hard word ceiling, and tables count toward that ceiling. Its opening lines give a style guide precedence over any conflicting instruction in the prompt:

```
READ FIRST — the style guide below overrides any conflicting instruction in this prompt.
{{style_guide}}
```